**How can code recognize the system prompt marker without matching its text?**

*It has `role: "user"`, so my filter counts it as a prompt.*

Check `provenance`. In the Claude Compliance API's example local session transcript (Claude Enterprise, sessions on users' machines), the marker that replaces the system prompt is the first record, shown here without its `type`, `id`, and `created_at` fields:

```json
{
  "role": "user",
  "model": null,
  "provenance": {"type": "synthetic_marker"},
  "content": [
    {"type": "text", "text": "[system prompt content not shown]", "truncated": true}
  ]
}
```

The ordinary user and assistant messages in that example have `provenance: null`. Testing `model` won't separate the marker from real prompts, because it is `null` on ordinary user messages too. The example's assistant messages use `model` to name the model that served the turn, `claude-opus-5-6`.